Reducing deployment complexity and simplifying web integration are the aims behind two best practices for geospatial development. Resourceless operations serve the first aim, and the bundled JavaScript client serves the second. Both appear as examples of the practices emphasized by the Amazon Location Service plugin, which developers can find in the Claude plugin marketplace on claude.com.